**Getting facts out of a file and into a channel's notes**

Suppose a team has a document listing who owns each report and wants Claude to keep those owners in mind in a Slack channel. The way to do it is to attach the document and state what to remember, in this case the report owners. Claude then stores those particular details and does not store the document. This is how Claude Tag memory treats files: it holds what the user names from an attachment, not a copy of the attachment.